The Zoom meeting that Yuki embedded in her cooking school's website isn't behaving, and she has almost no output to tell her where things go wrong. She wants the embedded component to report what it is doing.

Her page uses the Zoom Meeting SDK for Web, which has a debug logging switch. The Zoom plugin's testing guide in Anthropic's knowledge-work-plugins repository shows it: create a client with `ZoomMtgEmbedded.createClient()`, then pass `debug: true` to `client.init()`.

```javascript
const client = ZoomMtgEmbedded.createClient();

client.init({
  debug: true,  // Enable debug logs
  zoomAppRoot: document.getElementById('meetingSDKElement'),
  language: 'en-US',
});
```

The flag sits in the same options object as the other settings. In this example, `zoomAppRoot` receives the page element with the ID `meetingSDKElement`, and `language` is `'en-US'`. Yuki already had those two options, so her change is the single `debug` line.